The Webex Suite MCP, offered in the Claude marketplace as Webex for Claude, runs on the Webex account that the user already has. Its listing states that the meeting, messaging and Vidcast video features all work securely through that account, with "no new logins, no extra setup required." This is the listing's own claim about the integration.